A biostatistician is handed a draft protocol and checks two things first: were the adjustment variables chosen in advance, and is there a plan if the data turn out skewed?

Drafts made with the clinical-trial-protocol skill, in Anthropic's anthropics/healthcare repository, cover both in subsection 9.4.1, General Approach. The pre-specified covariates, meaning the variables the models adjust for, are age, sex, the baseline value of the primary endpoint and stratification factors, with a placeholder for other relevant covariates.

Each model assumption has a named check. Normality is assessed with Shapiro-Wilk and Q-Q plots. Homogeneity of variance is assessed with Levene's test. Proportional hazards, the assumption checked for Cox regression of time-to-event endpoints, is assessed with Schoenfeld residuals. If an assumption is violated, the plan falls back to transformations or nonparametric tests. The biostatistician's review is still needed, since the skill produces preliminary protocols only.